An architecture firm's IT lead pastes several add-on IDs from a colleague's chat message into a script that equips Claude for drawing reviews. The script stops with this message and status `400`:

```text
plugin_ids: names a Plugin that is not available to the organization
```

The error code is `plugin_not_available`. The Claude Tag API, a beta open only to Claude Enterprise organizations, returns it when a request adds a plugin to a Bundle and an added ID doesn't name any plugin that the organization can add. The IDs to examine are in `error.details.plugin_ids`, and the IT lead checks each one against the conditions for adding plugins.

Timing is worth checking as well. An uploaded plugin goes through a content scan, so if the error arrives right after the upload, the fix is to wait for the scan to finish and then retry.